# Glossary for background compaction on Claude Platform

**Background compaction (async compaction).** A beta Messages API feature, offered on select models, in which a request for a conversation summary runs while the conversation carries on with its full history. The summary replaces the summarized messages once it arrives.

**Beta header.** A value that opts a request into an experimental feature or a new model capability ahead of its move into the standard API.

**`compact-2026-09-04`.** The single beta that background compaction needs. In the Python SDK it is passed to `client.beta.messages.create` as `betas=["compact-2026-09-04"]`. Amazon Bedrock (bedrock-runtime) is a special case: there the feature is reached through the InvokeModel API, and the beta is sent in the request body.

**Compaction loop.** The ordinary pattern, in which the program waits for the summary before sending the next turn. The background variant sends the same compaction request and gets the same block back.

**Compaction block.** The summary content that a successful compaction request returns.

**`stop_reason` check.** The test that guards the swap. It is identical in the background variant and the ordinary loop: only the value `"compaction"` triggers the swap. With any other value no summary was produced, and the history stays exactly as it was.

**Swap.** Removing from the front of the history precisely the messages that the compaction request carried, and putting the returned message there.

**Kept turns.** The turns added while the summary was still being written. They survive the swap and sit after the block. When an application returns thinking blocks to a model with preserved thinking, the thinking inside these turns holds its validity only while the conditions for kept thinking are met.